# How to View and Check Adaptive Thinking on Claude Opus 5 or Claude Sonnet 5 (Amazon Bedrock, Python)

Adaptive thinking is the mode in which Claude chooses how much to reason before answering. Claude Opus 5 and Claude Sonnet 5 use it by default, but they omit the reasoning text unless asked.

**Step 1. Request the reasoning.** Set `display` to `summarized` in the `thinking` entry of `additional_model_fields`:

```python
additional_model_fields["thinking"] = {
    "type": "adaptive",
    "display": "summarized"
}
```

**Step 2. Send two requests with this configuration.** Make the first a quick factual question whose answer you know. Make the second hard, such as a multi-step analysis problem from your own work.

**Step 3. Confirm that thinking ran.** An accepted request proves only that the flag was valid. Look for both parts in each response: reasoning content and final text. A `redactedContent` field is the one exception, and it means that thinking ran but its text is encrypted.

**Step 4. Read the reasoning.** It should work through your question rather than repeat it.

**Step 5. Compare the responses.** The easy question usually returns quickly with little reasoning, and the hard one gets noticeably more. That gap is adaptive thinking allocating its reasoning.

**Step 6. Steer the amount if needed.** Combine adaptive thinking with the effort parameter. The effort level is soft guidance for how much Claude thinks, and it replaces the manual token budget that you would otherwise manage.